**Q: I assume the Playground plugin's design template just uses sliders for every setting. Is that right?**

No. The design-playground template of the playground skill (Playground plugin, anthropics/claude-plugins-official) picks the control according to the kind of decision being made. For sizes, spacing and radius it does use a slider, and its example is border-radius from 0–24px. Features that are simply on or off get a toggle, such as whether to show a border or apply a hover effect. When the user is choosing one option from a set, the template calls for a dropdown, with font-family and easing curve as its examples. A corner-radius setting would therefore be a slider, while a font choice would be a dropdown.